**What happens to a system prompt sent only once**

If a client sends `system` and `tools` on its first Messages API request and omits them afterward, the Claude API has to hold them somewhere. It keeps them, along with the conversation, in memory only, with encryption under a key that the server manages. Nothing of that content reaches durable storage. Deletion comes no later than 1 hour after the last use. This handling applies to message threads, the beta feature used through `/v1/messages` with `thread`, which is not eligible for zero data retention.